**Questions developers ask after switching a tool to `auto`**

These answers cover the `auto` permission policy in Claude Managed Agents (beta), under which the server checks every tool call before that call runs.

*One `bash` call went through and the next one was stopped. Is that a bug?*
No. The tool's name is only one input to the evaluation. The server also weighs the call's input, the calls the agent made earlier, and your intent, which means what you have asked for. Two calls to one tool can therefore end differently.

*What can happen to a call?*
There are three outcomes. A call the server determines to be safe proceeds as it would under `always_allow`. A call it evaluates as high-risk is denied. A call on which it reaches no determination waits for your approval, as under `always_ask`.

*Does a high-risk denial end the session?*
The session continues. The agent gets an error tool result with `is_error` set to `true` and the content `Permission to use {tool_name} has been denied.`

*Can my client approve the denied call anyway?*
It cannot. A client has no way to override that denial.

*Is every denial a judgment about risk?*
The `reason_code` inside the tool-use event's `evaluation` object answers this. A `deny` with `high_risk` means the server evaluated the call as high-risk. A `deny` with `indeterminate` means the server refused it without a determination, for instance because the organization is out of credits or at a spend limit. The same `indeterminate` code beside `ask` means that no determination was reached and the call paused for approval.

*Should the code appear in my UI?*
No. Branch on `reason_code` in your client and store it in audit records, but do not show it to end users as text.